Suppose one instruction file tells Claude to use 2-space indentation while another asks for something different. Faced with a contradiction like that, Claude in Claude Code may choose either instruction arbitrarily. Preventing it takes a periodic cleanup that deletes stale or clashing entries. The review should cover your CLAUDE.md files, any CLAUDE.md files nested in subdirectories, and the `.claude/rules/` directory.